An audit of an LLM eval under Anthropic's eval-audit-and-sweep workshop skill looks at four areas: task design, harness design, metrics hygiene, and grader design, the last including the biases of LLM judges. Findings are to be reported in language that is measured and non-dogmatic. The checklist and the reporting guidance both sit in `references/audit.md`, which the skill directs Claude to read before it begins Phase 1.